A signed compaction block is what the Claude API returns when an application sends the top-level `compaction` parameter, and it summarizes the messages that were sent. On later requests, the application sends that block first, in place of those messages. The block belongs to on-demand compaction, which Anthropic announced on September 14, 2026 as a beta on select models.